Anthropic's enterprise-search plugin has a search skill whose notes govern the form of Claude's reply in two ways. One note says, "Synthesize results into answers, do not just list raw search results". The next says, "Include source attribution so users can dig deeper". Together they ask for a combined answer drawn from connected tools such as chat, email and cloud storage, with an indication of where the information was found.